**The regression check in launch-your-agent**

The regression check in launch-your-agent, a Claude Code skill for building on Claude Managed Agents, happens after any agent update (v2, v3 and onward). The golden set, which is the founder's real past cases with known-good results, is re-run against the new version and the verdicts are diffed. The check catches "fixed one case, broke another". When the agent is on a scheduled deployment, the same re-run is the pre-flight check before the deployed agent version is changed.